**`reply_mode` in Update Slack Workspace**

`reply_mode` (`replyMode` in Java and PHP, `ReplyMode` in C# and Go) controls how Claude takes part in a Slack channel, and only a channel stores it. A workspace's JSON always shows it empty:

```json
"reply_mode": null
```

Sending a workspace any value other than `null`, including a well-formed `{"type": "automatic"}`, returns `400`. Sending `null` makes no change. Update Slack Workspace belongs to the Claude Tag API, a beta feature for Claude Enterprise organizations only.